While debugging a shell script, an open-source maintainer called Henrik has Claude Code run a command that lists the environment of a child process. One entry is something he never exported himself, and its name suggests an automated assistant. He wants to know where it came from before he goes hunting through his dotfiles.

The entry is `AI_AGENT`, and Claude Code put it there. Starting with version 2.1.120, Claude Code sets the `AI_AGENT` environment variable for its subprocesses, meaning the programs that it launches while working. The purpose is attribution: `gh`, the command-line tool for GitHub, can attribute traffic to Claude Code when the variable is present. Henrik's own configuration is not the cause, since Claude Code sets the variable itself for the subprocesses it starts.